**Q: Can I treat `400` errors as my guardrail for HIPAA-ineligible features on the Claude API?**

No. With HIPAA readiness enabled, you must not send protected health information (PHI) through a feature marked "No" for HIPAA in the eligibility tables, and you shouldn't count on the API to block it unless the feature's Details entry says otherwise. Some requests do fail:

```json
{
  "type": "error",
  "error": {
    "type": "invalid_request_error",
    "message": "The requested features are not available for HIPAA-configured organizations: code_execution."
  }
}
```

Others go through. The browser use tool is "No" for HIPAA, yet requests that include it are not blocked. When you get the error, remove the named features and retry. A request that succeeds doesn't prove coverage.